A product designer has a Claude plugin ready and two audiences in mind. Two teammates need it this afternoon, and the rest of the company might want it eventually. She isn't sure whether she needs anyone's sign-off.

On Claude Team and Enterprise plans, sharing and publishing differ in reach and approval. **Share** reaches only the people she names, and it needs no approval, so it suits the two teammates today. **Publish to org** can reach the whole organization through its library. If an Owner has set the organization's **Publishing** setting to **Requires review**, the published plugin waits until an Owner approves it. A person who can approve what members publish can have their own plugin skip that review. For the designer, the fitting order is to share now and publish for the wider audience.